`scripts/evaluation.py` is the evaluation harness of the mcp-builder skill in Anthropic's anthropics/skills GitHub repository. It tests an MCP server against a set of questions with known answers. The script has one positional argument, `eval_file`, which is the path to the evaluation XML file. Everything else is an optional flag: `-h`, `-t`, `-m`, `-c`, `-a`, `-e`, `-u`, `-H` and `-o`.

```
usage: evaluation.py [-h] [-t {stdio,sse,http}] [-m MODEL] [-c COMMAND]
                     [-a ARGS [ARGS ...]] [-e ENV [ENV ...]] [-u URL]
                     [-H HEADERS [HEADERS ...]] [-o OUTPUT]
                     eval_file
```